**`max_tokens` as a stop reason, and a cap on requests**

`max_tokens` is one of the stop reasons, other than `tool_use`, that a Claude API response can report. A minimal Python tool loop with thinking treats all of them alike:

```python
if response.stop_reason != "tool_use":
    break
```

Production code should handle those other stop reasons explicitly. It also needs a limit on how many requests a single turn may send, because a hand-written `while True` loop continues for as long as Claude keeps calling tools.